A property-management company is preparing a GKE Standard cluster for a maintenance-ticket agent, hosted with the `cma-sandboxes` Helm chart for Claude Managed Agents (beta). The cluster uses kube-dns, and the engineer wants sandboxes to resolve hostnames from the first session.

She first checks whether NodeLocal DNSCache is running, as it is by default on new Standard clusters. It is running if this command lists `node-local-dns` pods:

```bash
kubectl -n kube-system get pods
```

With the cache present, the chart needs an upstream address, which this command prints:

```bash
kubectl -n kube-system get svc kube-dns-upstream -o jsonpath='{.spec.clusterIP}'
```

She then adds a top-level setting to the chart's values file, `cma-values.yaml`, and replaces the placeholder with the printed address:

```yaml
gke: {dns: nodeLocalCache, kubeDnsUpstreamIP: <address>}
```